A TRES Finance type code does not always resemble the report's display name. `EXTENDED_RAW_TRANSACTIONS` stands for Realized Gains & Losses, `RAW_BALANCES` for Asset Balances, `RAW_BALANCES_V2` for Asset Balances V2, and `ARCHIVED_BALANCES` for Asset Balances - Archives. Others read closer to their names: `RECONCILIATION_LEDGER` means Ledger Reconciliation, `HISTORICAL_BALANCE` means Historical Balance Format, `ASSET_ROLL_FORWARD` means Asset Roll Forward, and `COST_BASIS_ROLL_FORWARD` means Cost Basis Roll Forward. These pairings appear in the Report Analysis Playbook of the tres-report-analyzer skill in the TRES Finance plugin for Claude Code.